**Which `ssh` program Claude Desktop runs**

A device may have several `ssh` programs installed, and the order of the user's `PATH` decides which one Claude Desktop picks for an SSH remote session: the first match is the one it runs. Mac and Linux devices may also see `/usr/bin/ssh` being run by the app. This lookup holds as long as an administrator hasn't pinned a specific OpenSSH installation, which is done with the `sshClientPath` setting.